**Q: How do I loop over the attendees in the Zoom Windows Meeting SDK?**

Use the SDK's `IList<T>` collection type, which is iterated with `GetCount()` for the number of entries and `GetItem(i)` for the entry at index `i`. The partner-built Zoom plugin's Windows Meeting SDK guide, in Anthropic's knowledge-work-plugins repository, shows this with the participants controller, `IMeetingParticipantsController`. Its `GetParticipantsList()` method returns an `IList<unsigned int>*` whose items are user IDs:

```cpp
IList<unsigned int>* participantList = participantsCtrl->GetParticipantsList();
int count = participantList->GetCount();
for (int i = 0; i < count; i++) {
    unsigned int userId = participantList->GetItem(i);
    // Use userId...
}
```

The guide presents `IList<T>` collections as one of the patterns common across all controllers.